Simpler JFrog Platform administration and DevSecOps (development, security and operations) context delivered straight into agents' development process are the two goals that one Claude plugin marketplace listing gives for connecting Claude Code to JFrog. The listing belongs to the JFrog plugin, the official Claude Code plugin made by JFrog, and these goals are the listing's own description of what the plugin is for.